**Helm command to install the MCP tunnel stack for Claude Enterprise? Can the release name be anything?**

The release name must keep `mcp-tunnel` in it. With Helm 3.19 or later, install the chart by the version and digest that you verified, and then wait for the Kubernetes rollout:

```bash
helm install mcp-tunnel \
  oci://us-docker.pkg.dev/anthropic-public-registry/charts/tunnel:<chart-version>@<chart-digest> \
  -n mcp-tunnel \
  -f values.yaml &&
  kubectl -n mcp-tunnel rollout status deployment/mcp-tunnel
```

Here the first `mcp-tunnel` is the release name and `-n mcp-tunnel` is the namespace. The `&&` runs the status check only after the install succeeds, and that check follows `deployment/mcp-tunnel` as its pods roll out.